By the end of a long session, Farah has the survey brief exactly as she wants it, after many rounds of corrections about layout and how teams are grouped. She is about to paste all those corrections into a text file so she can repeat them next quarter.

Claude Cowork can keep them as a skill instead. A plugin skill, such as `/org-planning` from the Human Resources plugin, is a starting point. Farah can customize it with her own practices and expertise, or save the work she has done as a skill of her own. In the same task, she sends:

```
Make what we've done in this task so far into a skill, or edit the /org-planning skill with my feedback.
```

This takes a few minutes of conversation, and from then on the skill runs with her standards.